`/pacing` is a command in the Windsor.ai for Paid Media plugin, which Windsor.ai made for Claude. It shows month-to-date ad spend against budget for every connected account, client or brand. Along with those figures, it identifies the accounts, clients or brands that are projected to over-spend or under-spend.